**Q: Need the short version for a project ticket: what are the stages of getting set up to offer EFS on Claude Platform?**

There are four stages for Enterprise Frontier Safeguards (EFS), in this order:

1. Accept the EFS terms in Anthropic's Verification Portal.
2. Check in the Claude Console that your organization has access.
3. Connect your bucket.
4. Create the workspace that has EFS turned on.

Steps 3 and 4 drop out if all of your customers hold their own key and bucket. Note on the ticket that this list is for Claude Platform. A company offering EFS on Amazon Bedrock uses a separate procedure written for Bedrock, and for other platforms the starting point is the EFS availability information.